**Q: I do closes for several small shops. When month-end-prep matches Stripe or PayPal settlements on Zoho Books, does the connector contribute anything, or is it all uploaded files?**

It contributes two things, according to the month-end-prep skill in Anthropic's Small Business plugin. The first is `list_customer_payments` for the month, which returns payments recorded against invoices along with `payment_mode` and `reference_number`. If a processor payout was recorded as a customer payment, it appears there. The second is the invoice field `payment_options.payment_gateways`, which shows the gateways, such as Stripe or PayPal, that an invoice was set up to accept. That indicates which processor's settlement to expect for the invoice.